**Which skills in Anthropic's Sales plugin help me learn about an account and write to the people there?**

Anthropic's Sales plugin (anthropics/knowledge-work-plugins) offers four for this.

`account-research` looks into a company or contact and returns an overview, recent news, likely priorities and fit against your ICP, or ideal customer profile. `account-context` pulls CRM data, email, docs, transcripts and team chat into one brief on an account.

For the people involved, `stakeholder-map` lays out roles, influence and sentiment in a deal, who's missing and your best way in. When it is time to make contact, `draft-outreach` writes a personalized email or a multi-touch sequence, and it adds the contact to a sequence when you ask.